**Fetching the rest of a long usage report**

One response from the Claude API's legacy usage report holds at most `limit` time buckets, so a long period can span several pages. The signal that results remain is `"has_more": true`. To continue, take the opaque cursor from the response, for example `page_MjAyNS0wNS0xNFQwMDowMDowMFo=`, and send it as the `page` query parameter. Repeat until `has_more` turns false and the cursor becomes `null`. That cursor is the `next_page` field of Get Messages Usage Report (`GET /v1/organizations/usage_report/messages`). Anthropic directs new integrations to `GET /v1/organizations/analytics/usage` in the Usage and Cost Analytics API.